From her desk at the shipyard office, an IT administrator runs a script that labels Claude projects by vessel, and it works. On a train, using her phone's hotspot, she runs the same script with the same Admin API key and gets status `403`. She suspects that someone reduced the key's permissions.

The error body settles the question. The script uses project tags in the Admin API (beta, header `ce-project-tags-2026-10-09`), and `error.details.error_code` is `ip_not_in_allowed_range`. That code means that the request came from outside her organization's IP allowlist, the set of addresses from which requests are accepted. She needs to send the request from an allowed address, such as the office network where it succeeded.

A permissions problem would look different. A `403` error with no error code means that the Admin API key lacks the scope that the request needs.